**Does the Python SDK's token counter break the result down by system prompt and user message? What do I actually get back?**

You get one total. In Anthropic's Python SDK, call `client.messages.count_tokens(...)` on an `anthropic.Anthropic()` client with arguments such as `model`, `system`, `tools` and `messages`. Then `response.json()` gives a single `input_tokens` field.

```python
client = anthropic.Anthropic()

response = client.messages.count_tokens(
    model="claude-opus-5-6",
    system="You are a scientist",
    messages=[{"role": "user", "content": "Hello, Claude"}],
)

print(response.json())
```

On `claude-opus-5-6` this request prints:

```json
{ "input_tokens": 14 }
```

That 14 is the total for the request, with the system prompt and the user message counted together. It is an estimate, and the actual input usage when creating the message might differ slightly.